From round ESC_ROUND on, the siege skill of the math-proof plugin adds four rules for the running summary that its judge rewrites each round: (i) Standing results, (ii) Dead ends, (iii) The chain and the missing statement, and (iv) Progress test. Rule (iii) asks the judge for mathematics of its own. The judge is therefore told to write the summary file with its carried-forward material and rules (i)–(ii) first, then extend it, because "a message spent only thinking can be cut off and what was not written is lost."